**Q: New to this. The cURL examples for archiving and deleting sessions all use `https://api.anthropic.com`. My team hosts Claude Managed Agents ourselves. Does the host in the URL matter?**

It matters, because the host decides who receives your credential. If you run a cURL sample unchanged, the request goes to `https://api.anthropic.com`, and you send your credential to Anthropic rather than to your own server.

When you point a client at a self-hosted Claude Managed Agents server, replace `https://api.anthropic.com` with `$ANTHROPIC_BASE_URL` in every cURL sample. Make the swap before you run the command, including for housekeeping calls such as archiving or deleting a session.